Ingrid administers Claude on an Enterprise plan for a hotel group. She wants one particular model unavailable to the regional managers who work in Cowork, the agentic-work tab in the Claude Desktop app, and so far she has only sent reminder emails asking them not to pick it.

The control she needs is an organization model restriction. She sets it by disabling the model in **Organization settings > Models** at claude.ai/admin-settings/models. On an Enterprise plan, this keeps the model out of Cowork and out of conversations in the new unified Claude experience. The Claude Code `availableModels` list won't do this job, because claude.ai stopped applying it there on November 30, 2026.

She should watch one exception. If she sees a setting for the **Auto** option and turns it on, members who get Auto can still use disabled models that it covers in Chat and Cowork.